**Reading the result of the connectivity check**

A museum's digital archivist, Hana, asked Claude in a Slack channel to fetch a storage bucket's details from Google. Claude pasted back a number and a block of JSON, and she wants to know whether that counts as success.

She ran the connectivity check for a Claude Tag Google Cloud identity connection, which has `@Claude` run this command with her own bucket's name in place of `example-reports`:

```text
curl -sS -o /tmp/resp.txt -w '%{http_code}' https://storage.googleapis.com/storage/v1/b/example-reports
```

Two things mark a pass: the printed HTTP status is 200, and the JSON body in `/tmp/resp.txt` has a `kind` of `storage#bucket`. Together they show that both stages worked. The first stage is the token exchange, where Claude trades its short-lived identity token at the workload identity pool. The second is the Cloud Storage API call made with the resulting credential.